**Q: Setting up a Claude project for monthly variance commentary. What files go in it, and what do I update each month?**

A Variance review project in Claude holds your commentary template, your account mapping, last month's approved commentary as an example of your format, and the budget-vs-actuals export. A sample set looks like this:

```
commentary-template.docx
account-mapping.xlsx
february-commentary-approved.docx
march-budget-vs-actuals.xlsx
```

Use your own versions or the closest files you have. After each close, add that month's budget-vs-actuals export, including its transaction detail. Start new chats about variance commentary inside the project, since chats started there use its files and instructions.